Traffic to three Mythos releases counts against a single combined rate limit, so calls to Claude Mythos 5 or Claude Mythos 5.1 share capacity with the newest one, Claude Mythos 5.2. Verified organizations can reach `claude-mythos-5-2` through two confirmed routes, the Claude API and Claude Models on Google Cloud (Anthropic managed). Claude Platform on AWS is not among its listed platforms, and any further platform needs checking on its docs page.